Update Plugin Marketplace is a Claude API endpoint that sets the default installation setting of a plugin marketplace. It applies to the organization's own marketplaces and is called with POST:

```
POST /v1/organizations/plugin_marketplaces/{marketplace_id}
```

Each Plugin in the marketplace that has no setting of its own receives the default as its organization-wide setting. The same holds for Plugins that are added to the marketplace later.